The `canopy-` prefix is mandatory on all AWS resources generated in the archived Long-Horizon Coding Agent Demo, where Canopy is the app the agent builds. Example names are `canopy-projects-table` and `canopy-create-project`. The IAM policies are scoped to `canopy-*`, so a resource without the prefix gets permission errors at runtime. The CDK stack is named `canopy-app-stack`.